An agent that reconciles invoices for a small accounting firm works in uneven steps. Fetching a vendor record is trivial. Working out why a payment was split across two invoices and a credit note is not. The developer has been wondering whether to pick one reasoning depth for the whole run, or to send easy steps and hard steps down separate code paths.

Neither is needed with adaptive thinking, in which Claude determines per request whether to think and for how long. It suits agent work where the need for reasoning changes from step to step, which describes this reconciliation run. It equally suits traffic that mixes hard requests with routine ones, such as the firm's client inbox.

On a supported model such as `claude-sonnet-5-6`, each Messages API request in the loop carries the same setting, `thinking` set to `{"type": "adaptive"}`, with no token budget.